A streaming response under server-side fallback, the Claude API beta (header `server-side-fallback-2026-07-01`) that retries a refused request on another model, keeps the retry on the same stream. Nothing that the client has already received is withdrawn. The handover shows up as a `fallback` content block, which consists of a `content_block_start` event and a `content_block_stop` event. No deltas arrive between the two.